**Q: How does the Zoom Linux Meeting SDK demo know which meeting to join and whether to capture media?**

It reads a file called `config.txt`. In the Linux Meeting SDK guide of the Zoom plugin for Claude, that file holds four values: `meeting_number`, `token` (your JWT), `meeting_password` and `recording_token`. Four more keys are flags set to "true" or "false": `GetVideoRawData`, `GetAudioRawData`, `SendVideoRawData` and `SendAudioRawData`. The guide's sample turns on both get flags, turns off both send flags and leaves the recording token empty:

```
meeting_number: "1234567890"
token: "YOUR_JWT_TOKEN"
meeting_password: "password123"
recording_token: ""
GetVideoRawData: "true"
GetAudioRawData: "true"
SendVideoRawData: "false"
SendAudioRawData: "false"
```